Collecting the text that Claude wrote for each request in an asynchronous batch means going through content blocks. For a Message Batches API result whose type is `"succeeded"`, the blocks with `block.type === "text"` supply the words through `block.text`. The TypeScript code below joins them into one string per request. The blocks are found in the `content` of the reply, which is located at `result.result.message`.

```typescript
const replies = new Map<string, string>();

for await (const result of await client.messages.batches.results(
  messageBatch.id,
)) {
  if (result.result.type !== "succeeded") continue;
  let text = "";
  for (const block of result.result.message.content) {
    if (block.type === "text") text += block.text;
  }
  replies.set(result.custom_id, text);
}
```